# Code review: MCP allow rules in a Claude Code `settings.json`

The project configures three MCP servers for Claude Code: `my.server`, `reports`, and `reports__v2`. The author wants to pre-approve `my.server` and `reports__v2` and to block `reports`. This is the submitted change:

```json
{
  "permissions": {
    "allow": ["mcp__my.server__*", "mcp__reports__v2"],
    "deny": ["mcp__reports"]
  }
}
```

**First allow entry.** A rule has to use the server name as the tool names show it. A dot or a space becomes an underscore there, so this should read `mcp__my_server__*`.

**Second allow entry.** Claude Code parses the bare `mcp__reports__v2` as a rule about a server named `reports`, so it approves none of the `reports__v2` tools. Shortening it to `mcp__reports` has the same problem. Any server name that contains `__` or ends in `_` needs the whole name plus the wildcard: `mcp__reports__v2__*`.

**Deny entry.** This reaches further than intended. In a deny or ask rule, `mcp__reports` also takes in every tool of `reports__v2`, and so would `mcp__reports__v2`. To block `reports` by itself, list its tools individually as `mcp__reports__<tool>`, or give one of the two servers a different name.

**Follow-up idea from the description.** The author suggests adding a specifier (called `ruleContent` in a permission update) to an MCP allow rule so that just some of a tool's calls are approved. Please skip that, because an MCP allow rule carrying a specifier matches no call at all. Leave the allow rule plain and block the unwanted calls by matching on an input parameter.